**Q: Token consumption over a date range, split by dimension. Which Claude organization analytics endpoint?**

That is Get Token Usage By Dimension, in the Claude platform's beta organization Analytics API:

```
GET /v1/organizations/analytics/usage
```

It returns token usage across a date range, broken out by dimension. Take care with the similarly named paths in the same API: `GET /v1/organizations/analytics/usage_report` (Get Token Usage Over Time) and `GET /v1/organizations/analytics/user_usage_report` (Get Per-User Token Usage) are both marked Legacy. For money rather than tokens, `GET /v1/organizations/analytics/cost` returns cost in USD across a date range, also broken out by dimension.